**Sending a user's answer to a waiting MCP task**

After the user types "Hello World!" in reply to an input request named `echo_input`, the MCP (Model Context Protocol) client files the answer under that same key in `inputResponses`:

```json
"inputResponses": {
  "echo_input": {
    "action": "accept",
    "content": { "input": "Hello World!" }
  }
}
```

To say which Task the answer belongs to, the params also include `_meta` with `"io.modelcontextprotocol/related-task": {"taskId": "echo_dc792e24-01b5-4c0a-abcb-0559848ca3c5"}`. The method that delivers both is `tasks/input_response`, as shown in SEP-2322 (Multi Round-Trip Requests, dated 2026-02-03). That proposal documents the design as accepted, and the current specification takes priority over it.